The "Disconnect" button for Claude's Microsoft 365 connector removes Claude's access to the user's Microsoft 365 data. To use it, find Microsoft 365 in the connected services and click "Disconnect." For a work or school account, reconnecting later needs no reapproval from an admin, as long as the admin's consent is still active.